Reviewers on an esports statistics site want to see what a pull request will do to their live Claude Managed Agents setup, and they want merged changes to go out without anyone opening a laptop.

`ant apply`, in Anthropic's `ant` CLI (2.18.0 or later), covers both in CI. The job runs from the directory that holds `claude-lock.json`, the record of resource IDs, which is normally the repo root:

```sh
# on pull requests
ant apply --dry-run agents environments

# only on push to the default branch
ant apply --yes agents environments
```

`--dry-run` prints the plan and changes nothing. `--yes` approves the plan, which is appropriate on the default branch because the merge is the approval. After applying, the job commits `claude-lock.json`. Both commands name the project's resource directories rather than `.`, since a walk of `.` would also apply look-alike files elsewhere in the repo.